Mounting a GitHub repo in a Claude Managed Agents session raises three questions: where it should be placed, which token to use, and which branch to work on. Under the `managed-agents-2026-04-01` beta, each answer has its own field on the `github_repository` entry in the `resources` array of `POST /v1/sessions`. A location like `/workspace/repo` belongs in `mount_path`, a `ghp_...` GitHub token belongs in `authorization_token`, and the branch choice belongs in `checkout`.

```json
"mount_path": "/workspace/repo",
"authorization_token": "ghp_...",
"checkout": { "type": "branch", "name": "feature-branch" }
```